The four sources of truth for Anthropic's analytics agents (the semantic layer, lineage and the transformation graph, the query corpus, and business context) share one failure pattern, according to Anthropic's data team: poor or stale documentation. In its June 3, 2026 article, the team calls Claude exceptionally useful for closing that gap, citing drafting column descriptions, proposing metric docs from query patterns, and flagging undocumented models in CI. Curation and ownership, however, are managed by humans.